**A valid range, but one DNS record too many**

Ingrid, a DNS administrator at a research institute, gave the internal Claude Code sign-in server an IPv4 record in the institute's public block and added an IPv6 record out of habit. Developers are refused at `/login`.

The server is a Claude apps gateway inside a block listed in the `gatewayInternalNetworks` managed setting (Claude Code v2.1.268 or later). For such a gateway, `/login` applies three checks:

1. Every address the hostname resolves to is inside that one block. Records outside it cause refusal, private and IPv6 addresses included.
2. The developer's machine connects from inside the same block.
3. The connection is direct.

The IPv6 record fails the first check, so Ingrid removes it. When all three pass, the trust prompt adds a line naming the machine's address, the gateway's address, and the declared block that contains both.